**Questions and answers on how Claude finds information (April 15, 2025 announcement)**

**How does the Research feature in the Claude apps work through a question?**
Anthropic says Claude works agentically in Research, meaning it chooses its own next steps. It carries out multiple searches, each building on the earlier ones, and determines what to look into next. Different angles of the question are explored automatically, and open questions are handled systematically.

**What can a user ask once Google Workspace is connected?**
One example from Anthropic is asking Claude to gather last week's meeting notes, find action items in follow-up email threads, and search relevant documents for added context. Inline citations let the user verify each source.

**Must the user name the files to search?**
Not in a Claude Enterprise organization where an admin has enabled Google Docs cataloging. Cataloging applies secure retrieval augmented generation techniques so that Claude can search across the organization's documents without being given exact files. Anthropic describes its security as enterprise-grade and says the data stays within the organization's control.

**Is Research with Google Workspace meant only for business?**
Anthropic also gave personal examples. A university student can build a personalized study plan from past course materials and notes plus current academic research and learning resources. A parent can have Claude scan emails and calendar events while it checks the web for school calendars, local community events and weather forecasts.

**What did Anthropic say would come next?**
At the launch, the company said that over the coming weeks it would expand the content sources available to Claude and its ability to research in more depth.